**I assumed the Pyvar Derivatives plugin just bundles a pricing library that does all the maths offline on my machine. Is that how it works?**

The Claude marketplace listing describes it differently. Pyvar Derivatives includes a skill called `pyvar-derivatives`, and the listing says this skill runs pyvar's 62 derivatives-pricing functions on the live pyvar.com API. In other words, the functions are run through pyvar's online service, which does not match the offline library you had in mind. The skill appears under the "What's included" heading of the plugin's page on claude.com, where its description begins: "Run pyvar's 62 derivatives-pricing functions on the live pyvar.com API".